`get_profit_and_loss` is the Xero connector tool that the month-end-prep skill, part of Anthropic's Small Business plugin, has Claude call for the month being closed, from its first day to its last. The report is pulled on accrual basis unless the owner runs cash. Claude takes four figures from it: total revenue, gross profit, net income and total operating expenses. The skill's Xero reference says its tool names come from the connector's published surface and should each be confirmed against the connected server before the first live close.